Question 4 of the `smb-onboard` checklist in Anthropic's Small Business plugin covers tools already in use. Its wording is: "Which tools do you already use day-to-day? Your bookkeeping software, email, online store or point of sale, a CRM, team chat…" Claude is told to ask by category and never by product name, and the owner is the one who names the vendors.